**A profile already tied to another organization**

Imagine a user profile that is linked to your app through one Claude organization, and an approval then arrives for a second organization. The Claude Platform OAuth beta refuses it on the redirect, and does likewise in the reverse case, where the organization is linked through some other profile. A competing link created between approval and code exchange gets refused at the token endpoint. All of these use one code, the only non-standard redirect error: `user_profile_already_linked`.